**Stopping Claude from deploying because the code looks ready**

Committing, deploying and sending a Slack message all have side effects, and a Claude Code user usually wants to choose when they happen. Since Claude can by default invoke any skill it finds relevant, a `/deploy` skill might otherwise run just because the code appears finished. The same concern applies to skills like `/commit` and `/send-slack-message`. The user keeps the ability to invoke such a skill, and Claude loses the ability to invoke it on its own, once the skill's frontmatter contains this line:

```yaml
disable-model-invocation: true
```